**Question:** About to start a prompt-cleanup round to lower our Claude API spend. Anything I should write down first?

**Answer:** Yes, a falsifier: a result, fixed in advance, that would show the idea failed. Name a specific cost bar before the round begins and register a statement such as "if the cleaned prompt does not come in under this bar, the prompt lever is exhausted here." Should the cleanup miss the bar, say so, record the finding and close that lever. Without a registered bar, a round with no win invites another round of edits that cannot pay off. This outcome does happen: one measured cleanup was predicted to cut cost by about 32% and saved nothing.